Lena is rebuilding a city library's catalog pages, and visitors arrive with all kinds of browsers. For each feature she considers, she has the same question: can it be used as is, or does it need a backup for browsers that lack it?

The Modern Web Guidance skill, part of a Claude marketplace plugin for coding agents, draws exactly this line. Features classed as "Baseline Widely available" need no fallbacks. Newer features require progressive enhancement, the practice of starting from a version that works broadly and layering the newer capability on top. The skill distinguishes the two groups and provides nuanced fallback recommendations for each. When Lena's agent works with the skill, it can skip fallback code for a "Baseline Widely available" feature and follow the skill's recommendations when a feature is newer.